At home, spoken chats with Claude go smoothly for Yuki, a market-stall florist. At the stall, with customers and neighboring vendors all talking, she has resorted to cupping a hand around her phone.

The fix is to change how Claude listens. Voice mode, in beta on every Claude plan across mobile, desktop and web, offers two ways to talk. Hands-free, the default, listens continuously and replies at natural pauses. It performs best in a quiet space where Claude can detect just one voice. Push-to-talk is meant for noisy or crowded places: Yuki holds a button while she speaks and lets go when she has finished. That gives her control over when Claude is listening, so she should switch to push-to-talk at the market and keep hands-free for her quiet kitchen.